**I deployed Anthropic's sample gateway for Claude Tag, and I figured the connection check would pass out of the box. It rejects everything. What did I miss?**

Most likely the control-subject entry in `config.yaml`. The connection check in Claude Tag's Federated agent access requires the gateway to accept a token for your **Control subject** with a 2xx status. With the sample gateway (github.com/anthropics/claude-tag-wif-gateway-sample), add the **Control subject** as a `principals` entry in `config.yaml` and give the entry this setting:

```yaml
allowed_services: []
```

That entry must carry your real organization ID, so check the value if an entry is already there. If the gateway still rejects every token, look for a wrong issuer, audience, or key setting.